**Q: Typing `claude` just prints `Illegal instruction`. I assume the native installer is broken, so I'll switch to a different install method. Will that work?**

No. Alternative install methods download the same native Claude Code binary, so you'd hit the same failure.

`Illegal instruction`, whether it comes from `claude` or from the installer, means the native binary uses CPU instructions that your processor doesn't support. There are two causes to check:

* **Architecture mismatch:** the installer downloaded a binary for the wrong CPU type, such as x86 on an ARM server. `uname -m` shows your architecture on macOS or Linux.
* **Missing instruction set:** on x64 Linux the binary needs SSE4.2, which older processors lack and virtual machines can hide.

Changing how you install Claude Code resolves neither cause.